**Connection dropped while Claude was streaming a tool call. Can I resume from the half-finished tool call?**

You can't. A streamed message from the Claude Messages API can hold several content blocks, such as `text`, `tool_use` and `thinking`. Tool use blocks and thinking blocks cannot be partially recovered after an interruption. What you can do is resume streaming from the most recent text block.

Make your recovery code check block types, so it doesn't treat the whole message as one string. When you build the continuation request, base it on that latest text block. One exception: if the request uses strict tools or structured outputs, don't continue at all. Discard the partial output and send the request again.